**The `zoom` result and the points that follow it**

A `zoom` result is an image that your driver returns for a `region` Claude requested, in the beta computer toolset of Anthropic's Python and TypeScript SDKs. Returning it doesn't reset the frame of reference. With supported models such as `claude-opus-5-6`, the `coordinate` in the following call is a pixel position in the full screenshot and not in the zoomed picture. A driver that converts screenshot pixels to display pixels keeps applying its usual conversion after a zoom.